Launch day for a coffee roaster's wholesale-ordering agent is tomorrow, and the company-run server can't see which models its provider offers. The developer wants a recently released Claude model anyway and considers falling back to an older one.

A model entry avoids that. A self-hosted Claude Managed Agents server on the `anthropic` (Claude API) or `bedrock` (Amazon Bedrock) provider normally finds a model newer than its release in the provider's model list. When it can't read the list, saving an agent that names the unfound model fails with `model is not supported`. Adding a model entry to the server's settings lets it use the model without the list.

The entry should include `effort_default`, the model's default effort level. If that's left out, the model can inherit the default effort level of an earlier model. He restarts the servers once the entry is added.